`client.beta.webhooks.unwrap()` in the Python SDK verifies and parses a Claude Managed Agents (beta) webhook delivery. Install the extra with `pip install "anthropic[webhooks]"`, and set `ANTHROPIC_WEBHOOK_SIGNING_KEY` to the endpoint's signing secret. In Flask, pass the request body as text together with the headers. An invalid signature or stale payload raises `standardwebhooks.WebhookVerificationError`, which the handler turns into a 400.

```python
from flask import Flask, request
import anthropic
import standardwebhooks

client = anthropic.Anthropic()
app = Flask(__name__)


@app.route("/webhook", methods=["POST"])
def webhook():
    try:
        event = client.beta.webhooks.unwrap(
            request.get_data(as_text=True),
            headers=dict(request.headers),
        )
    except standardwebhooks.WebhookVerificationError:
        return "invalid signature", 400
    return "", 200
```